The director of a community library has to tell her board which website fix comes first. She also expects board members to ask how far a small patron study can be trusted and what it left unanswered.

The last three parts of a `/research-synthesis` report address these points. The skill comes with the Design plugin in Anthropic's anthropics/knowledge-work-plugins repository, and its output template ranks recommendations by priority, each with a reason:

```markdown
### Recommendations
1. **[High priority]** — [Why, based on which findings]
2. **[Medium priority]** — [Why]
3. **[Lower priority]** — [Why]
```

The high-priority item states which findings it is based on, so the director can trace it to evidence. The template then closes with Questions for Further Research, listing what is still unknown, and Methodology Notes, which record how the research was conducted and any limitations or biases.